# Design Note: Making a Quarterly Reserve Review With Claude Repeatable

An insurance reserve review runs the same loop each quarter, which makes its shape worth settling before reuse. This note covers four parts of the Claude Academy workflow, which starts in Claude Cowork and continues in Claude for Excel.

**Inputs.** Claude needs the reserve workbook and the prior-year filing memo. A user either drags both files in or, in the Claude desktop app, grants Claude access to the valuation folder.

**Output.** Claude's brief sorts findings into two groups and lists the exact cells to look at. One group is broken formulas. In the Personal Auto BI example these were a development factor typed in as a fixed number (`Triangles!K47`), a cell reading from the wrong column (`Roll-forward!E22`), and a revised tail factor that never reached the calculation (`BF Method!D38`). The other group is real movement, such as the $9.6M rise in IBNR (incurred but not reported) reserves. The first group is repaired in the workbook, and the second is explained in the filing narrative.

**Verification.** Cell references make each flag checkable. In the Claude for Excel sidebar, a click on a reference takes Excel to that cell, and the user should inspect the formula and its neighbors before approving an edit. In the `Triangles!K47` case, every other cell in column K pulled from a factor table on `Methodology!B14`.

**Reuse.** After the review works for a single segment, the user asks Claude to save it as a skill, so that next quarter's review follows the same steps for every line of business.